If a sweep date were stamped before anyone reviewed the results, the unreviewed sweep would roll forward silently and the following sweep would pay less attention to those same AI policy gaps. To prevent this, Claude is instructed to wait for a human acknowledgment such as "results reviewed" or "sweep acknowledged". It then sets `Last policy sweep` to the date of acknowledgment and `gaps_found` to that sweep's count of REQUIRED and ADVISABLE gaps combined. The rule is part of the policy-monitor skill in the ai-governance-legal plugin of Anthropic's claude-for-legal repository.